**asset-comps: research sources**

The Research phase of the asset-comps skill, in Anthropic's anthropics/life-sciences repository, draws on six kinds of source. ChEMBL supplies drug details, mechanism and target information. A trial registry supplies trial design, endpoints and results. FDA documents, found by web search on accessdata.fda.gov and then fetched, supply approved drug labels and safety information. PubMed supplies published efficacy and safety data. Web search covers gap filling, conference data and recent news. Licensed data, where the user has it, supplies pipeline and competitor data.